# How to close out a Binder Gauntlet run on Kubernetes

These steps apply to Route B of Binder Gauntlet (Anthropic's anthropics/life-sciences repository), where a Claude Code session runs binder design steps as Kubernetes Jobs that share a work volume mounted at `/work`. A small utility pod mounts the same volume so that files can be copied on and off. The cluster guide notes that this route has not yet been run on a customer's cluster.

1. **Collect results selectively.** Have the session bring back tables and selected models instead of whole prediction folders, and confirm that `designs.csv` and `report.md` in the working folder are current.
2. **Check that nothing is running.** The session is to finish with no work still active.
3. **List this run's objects.** Each one is named `<run-id>-<step>-<suffix>` and carries two labels. The listing must match both:

   ```
   app=binder-design,run=<run-id>
   ```

4. **Remove by exact name.** The utility pod goes this way. Deleting by one broad label alone, or across namespaces, is ruled out, because in a shared namespace a broad selector removes other people's work.
5. **Copy what you need before releasing the volume.** The session leaves it in place and removes it, by name, only on your instruction.
6. **Remove the volume when the campaign is archived.** It holds target files, every candidate sequence and model, and the scores. On your own targets the guide counts that as confidential material, which is why it also advises keeping the namespace and storage somewhere such material may live.

Most of that data never reaches the model. The model receives only what the session reads, namely job status, log tails, and the tables and files it opens, while the bulk stays on the volume or shared filesystem.